An internal coding assistant at a ride-sharing cooperative handles two unrelated chores: drafting commit messages and working with PDF driver handbooks. Often the only clue to which chore applies is what the person typed.

Each chore can be an Agent Skill whose `description` ends in a "Use when" clause tied to the user's request or wording. Claude uses that field in `SKILL.md` to choose among Skills. Anthropic's Git Commit Helper example keys on what the user asks for:

```yaml
description: Generate descriptive commit messages by analyzing git diffs. Use when the user asks for help writing commit messages or reviewing staged changes.
```

The PDF Processing example keys partly on what the user mentions:

```yaml
description: Extract text and tables from PDF files, fill forms, merge documents. Use when working with PDF files or when the user mentions PDFs, forms, or document extraction.
```

Both state capabilities first and triggers second.